A team told only that its Claude API feature became faster cannot yet judge the trade, since the answers may have changed or the bill may have grown. Three things settle that question when they appear together: seconds, quality and cost. If part of the gain requires higher spending, the team also needs to see what remains when only the changes that add no cost are applied. Reporting in this form is a fixed ground rule of the claude-api skill's latency workflow, `/claude-api latency-optimize`.